# How to fetch the default Claude Code managed settings with curl

These steps call `GET /v1/organizations/claude_code/managed_settings/rbac_group_default`, the Claude API endpoint that returns an organization's default Claude Code managed settings. It belongs to the beta Claude Code Managed Settings API, which only Claude Enterprise organizations can use.

**1. Prepare the credential.** The endpoint accepts an organization-level Admin API key that carries the `read:claude_code_managed_settings` scope. Put that key in the `ANTHROPIC_API_KEY` environment variable so that the command below can send it as a bearer token.

**2. Add the beta header.** Each request has to carry `anthropic-beta: ce-claude-code-managed-settings-2026-10-06`. Leaving it out produces a `404`. The same status comes back when the organization has not been enabled for this beta.

**3. Decide on the version header.** Of the two Anthropic headers, only `anthropic-beta`, which is an array of AnthropicBeta values, is required. The `anthropic-version` header is an optional string, and the command here sets it to `2026-10-21`.

**4. Send the request.**

```bash
curl https://api.anthropic.com/v1/organizations/claude_code/managed_settings/rbac_group_default \
    -H 'anthropic-version: 2026-10-21' \
    -H 'anthropic-beta: ce-claude-code-managed-settings-2026-10-06' \
    -H "Authorization: Bearer $ANTHROPIC_API_KEY"
```

The first two headers use single quotes because their values are literal. The `Authorization` header uses double quotes so that the shell substitutes the key for `$ANTHROPIC_API_KEY`. If you shorten the command, the `anthropic-version` line is the one header you may drop.